**Q: I connected a Notion MCP server and asked "how do Notion databases work?" No tool call happened. Is my connection broken?**

That result alone doesn't point to a fault; it is the expected behavior. With the beta MCP connector in the Messages API, supported models such as `claude-opus-5-6` do not call a Model Context Protocol (MCP) tool for general knowledge questions about the connected service. How Notion databases work is general knowledge, so the model answers directly. To exercise the server, ask about your own content: "what's in my Projects database?" triggers the tool. The deciding factor is whether the request maps to a tool's described capability, not whether it mentions Notion.